**Questions and answers on the Claude API's Workspace Members resource**

*What operations does the resource offer?*
There are five: List Workspace Members, Create Workspace Member, Get Workspace Member, Update Workspace Member and Delete Workspace Member. They belong to the organization part of the Claude API.

*Is there a common path?*
Yes. All five are found under `/v1/organizations/workspaces/{workspace_id}/members`, where `{workspace_id}` is replaced by the ID of the Workspace in question.

*Which call lists the members of a Workspace?*
That is List Workspace Members, a GET request that needs only the Workspace ID in its path:

```
GET /v1/organizations/workspaces/{workspace_id}/members
```

*Which HTTP method does an update use?*
Update Workspace Member is sent with POST. Its path extends the common one with `{user_id}`, the ID of the User:

```
POST /v1/organizations/workspaces/{workspace_id}/members/{user_id}
```

*What is `MemberRemoveResponse`?*
It is an object of the Workspace Members resource, documented with Delete Workspace Member. It carries three fields, named `type`, `user_id` and `workspace_id`.

*What do those fields contain?*
`user_id` is a string with the ID of the User, and `workspace_id` is a string with the ID of the Workspace. The remaining field, `type`, names the deleted object type.

*Can `type` take different values?*
For Workspace Members it cannot. The value is always `"workspace_member_deleted"`, which is also the default for the field.